Lovable, Replit and Rork are app-building platforms filed under Coding tools in the "Powered by Claude" directory, where Anthropic lists businesses that use Claude. Lovable offers AI-powered development with code generation and automated workflows. Replit lets technical or non-technical users build and deploy full-stack apps from the browser without installation, setup or configuration. Rork builds a real mobile app from plain English and, per its listing, publishes to the App Store in three clicks.